**Guarding against broken tool arguments in a Java stream**

Imagine a search tool that expects a query, but the streamed tool call from Claude ends before its arguments are complete. With the Anthropic Java SDK, the assembled message then shows that tool's input as `{}`. The same empty object appears when the arguments aren't valid JSON. Executing the search at that point would mean running it without a query. This is how `MessageAccumulator`, which builds the final message from stream events, reports such input, so an application should inspect the input and `stopReason()` ahead of any tool execution.